**Once I add the SuperBooks connector, what day-to-day bookkeeping can Claude actually do for me?**

Claude works on your books from your own SuperBooks account. With the SuperBooks connector from the Claude marketplace, it can list transactions and inspect them, and it can fix a transaction's category or status. It can find invoices that are unpaid or overdue, look up an existing customer or add a new one, and search your receipts and documents. Matching a receipt to its transaction is supported too, as is tracking time. A typical request might be asking Claude to show overdue invoices, or to find the receipt that belongs to a particular bank transaction and match the two.